A research software engineer named Yuki connects Claude Code straight to AWS, with no gateway in between. Since turning on the Mantle endpoint with `CLAUDE_CODE_USE_MANTLE`, she gets a `400` that names her model ID. Her workaround has been toggling Mantle off whenever she needs that model.

The error means Mantle, whose model lineup is separate from the standard Amazon Bedrock catalog, doesn't serve that ID. For a direct connection there are two fixes. Yuki can change to a Mantle-format model ID for a model Mantle serves. Or she can run Mantle alongside the Amazon Bedrock Invoke API, so that IDs in other formats, such as the inference profile ID `us.anthropic.claude-sonnet-4-6`, are sent to the Invoke API. Users who go through a gateway follow a different step and ask its operator.